The Explain by Scrimba plugin, which is listed in the Claude marketplace, includes two components. The first is named Scrimba Explain, and it connects to scrimba.com. The second is named `explain`, and it creates a Scrimba video explainer, meaning an instantly generated, narrated video that is rendered live on scrimba.com.